**Q: I'm halfway through the Claude for Government organization setup wizard and have a meeting in five minutes. Do I have to get to the end in one sitting?**

You can stop wherever you are. Every step of the Claude for Government organization setup wizard offers **Continue later**, which takes you out of the wizard. When you're ready to pick it up again, go to the organization admin portal and use the setup banner, the one reading **A few steps remain before your team can use Claude**. Its **Resume setup** control reopens the wizard. The banner stays in the portal until every required setup item is complete.